Amazon Bedrock is the service through which the education company Dolly deploys Claude. Dolly CTO Owen Morgan explained the choice: "Using Amazon Bedrock ensures we maintain control of data sovereignty and it fits into our existing deployment and monitoring processes." Anthropic's Dolly case study added that this level of control was non-negotiable for schools handling sensitive student data.